When a model declines a request in Amara's Ruby publishing tool, her own rescue code resends it to a second model. She would rather stop maintaining that logic, and one of her deployments goes through an API provider that cannot do the switch on the server.

The Anthropic Ruby SDK handles this with fallbacks in two forms. Version 1.47.0 (2026-06-09) added support for server-side fallbacks on refusal. For API providers that do not support server-side fallbacks, version 1.54.0 (2026-07-01) added a client-side fallbacks middleware, which runs in the SDK client and suits Amara's second deployment.

Version 1.59.0 (2026-07-24) extended both forms: it expanded the client-side fallback credit token types and added a default option for server-side fallbacks. Upgrading to 1.59.0 or later gives her all of these.